**Is it fine to quote a score from my terminal output, as long as the log shows where it came from?**

No. When you hill-climb a Claude app against an eval, a run log cannot be the only home for a number you intend to report. Each round has its own directory, `vN/` (`v1/`, `v2/` and so on), holding per-case results in `vN/results.jsonl`, the aggregate in `vN/summary.json` and transcripts in `vN/traces/`. Any figure that you will report has to land in that recorded layout. The rule also covers held-out cases that were authored privately: both the cases and their raw results go into `vN/`. Write them there first, and quote the score afterwards.